**`allowed_hosts` must fit inside the server's list**

`allowed_hosts` lists the hosts of an environment variable credential; Java and PHP spell it `allowedHosts`, C# and Go `AllowedHosts`. A self-hosted Claude Managed Agents server requires each entry to appear in its own `egress.allowed_hostnames` setting. The credential's `networking` field (`Networking` in C# and Go) must also have the type `limited`. These are two checks among the rules that the server adds, and a request that breaks a rule receives a `400` error naming the field.